`"subagents": {"type": "disabled"}` turns delegation off for a Claude Managed Agents (beta) agent. It suits an agent that has an advisor model and no subagents when you move it from `coordinator` to `multiagent_20261001`:

```json
{
  "multiagent": {
    "type": "multiagent_20261001",
    "subagents": { "type": "disabled" },
    "advisor": { "type": "enabled", "model": "claude-opus-5-6" }
  }
}
```

Disabling just `subagents.inline_agents`, which governs subagents that the agent defines itself, is no substitute: with no agents listed, that request fails with a 400 error. Amazon Bedrock offers neither this type nor advisors.